**Did NDWA decide to build Ask Aya with AI first and then ask workers for feedback?**

No, the workers came first. Before building Ask Aya, its support tool built on Claude, the National Domestic Workers Alliance (NDWA) asked 1,000 workers which problem to solve and whether AI should be part of the answer at all. President Ai-jen Poo said, "We weren't even sure it was going to be AI in the beginning." In 2024, members of NDWA's home care council went to San Francisco to meet technology companies. They carried what they learned back to a national assembly, and that assembly ratified a set of core principles for the tool.